`/litigation-legal:oc-status` is a command in the Litigation Counsel Plugin (`litigation-legal`) from Anthropic's anthropics/claude-for-legal repository. It drafts weekly status-request emails to outside counsel (OC) across the portfolio of matters.

```
/litigation-legal:oc-status
```

If a Gmail MCP server is available and authenticated, the command creates Gmail drafts. Otherwise it falls back to markdown drafts written to `oc-status/[YYYY-MM-DD]/[slug].md`.